**Next and Previous buttons for a Managed Agents session table**

A dashboard that shows Claude Managed Agents (beta) sessions a screenful at a time needs a page size, a way forward, a way back, and a signal for each end. `GET /v1/sessions` covers all of these. Set the screenful with `limit`. Wire the Next button to send `next_page` as the `page` parameter, and the Previous button to send `prev_page` the same way. Disable Next when `next_page` comes back `null`, meaning nothing more is left, and disable Previous when `prev_page` is `null`, which marks the first page.